Mods in Claude Code, which are small TypeScript functions that hook into Claude Code's actions, can be put to several uses that Anthropic lists. A mod can rewrite a prompt. It can block a tool call or retry one. It can redact secrets from tool output. It can also add buttons and panes to the terminal or to the desktop app.